The `thinking-binding-controls-2026-08-01` beta header must accompany `thinking.block_binding` all the way to the Claude API. The pair lets callers on models with preserved thinking choose `"drop_block"` for thinking that fails the prefix check. A proxy or gateway that strips the header but forwards the setting produces a request that gets a 400 error. The beta name travels in `anthropic-beta`, which an intermediary should relay as it was sent.